**Why tagging a session fails in the Python Agent SDK**

A tag that has nothing left in it once Unicode sanitization has run is rejected with a `ValueError`, and a session ID that isn't a valid UUID produces the same exception type. When the problem is that no matching session can be located, the error is `FileNotFoundError` instead. These rules belong to `tag_session()` in the Python Agent SDK (`claude-agent-sdk`), which sanitizes each tag string before it is stored, so the emptiness check applies to the cleaned value.

```python
from claude_agent_sdk import tag_session

tag_session("not-a-uuid", "needs-review")  # raises ValueError
```